A gym owner has run the same few social ads for months. Clicks are slipping, and she wonders whether people are tired of seeing them and how to reach new people who resemble her current members. The listing for Adspirer, a plugin on the Claude marketplace, names three capabilities that match her situation. It says Adspirer builds lookalike and custom audiences, refreshes ad copy and creative, and catches creative fatigue early. Creative fatigue is the decline in an ad's performance as an audience sees it too often, and a lookalike audience targets people similar to an existing group. She could turn to Adspirer for new audiences, for updated wording and visuals, and for an early sign that ads are wearing out.